A data team lead at a grocery distributor notices that his question-answering bot handles sums, product names and regions all in one place, and he asks whether those jobs could be divided. L'Oréal divided them. Rather than relying on a single model for all tasks, it built specialized agents for specific functions in its conversational analytics system, where employees ask data questions in natural language and Claude acts as orchestrator. Calculations are routed by Claude to a dedicated calculator agent. Product dimensions are delegated to a product master data agent. Geography queries are handled by a geography master data agent. Claude also coordinates with semantic API agents and data retrieval systems. According to the Claude Platform case study on L'Oréal, routing queries to purpose-built agents maintains high accuracy across diverse analytical tasks.